**Cost with no project**

Cost with no project is the portion of spend that a Usage and Cost Analytics API report grouped by claude.ai project lists under a `null` project. Examples include part of the cost of each claude.ai Research run and most usage from before reporting by project was available to your organization; these are not the only possible contents. Decide how to handle such rows before charging costs back. Grouping by project is in beta for Claude Enterprise organizations with access to project tags.